A platform engineer at a publishing house once switched an agent's tools off by default. Months later he deletes that line while tidying the file, applies the change, and is puzzled that the tools stay off.

This is how the `anthropic_beta_agent` resource in the Anthropic Terraform provider behaves. The Boolean `tools.agent_toolset_20260401.default_config.enabled` sets whether tools are enabled and available to Claude by default, and it defaults to true if not specified. Removing it from the configuration, however, keeps the current value. That kept value isn't guaranteed to last, since editing or moving the list entry can reset it.

To turn the tools of this Claude Managed Agents agent back on, he states the value he wants:

```terraform
tools = [{
  agent_toolset_20260401 = {
    default_config = { enabled = true }
  }
}]
```

An individual tool's own `enabled` attribute still overrides this default.